The Marketing plugin is one of Anthropic's own plugins, hosted in the GitHub repository anthropics/knowledge-work-plugins. It is primarily designed for Cowork, Anthropic's agentic desktop application, though it also works in Claude Code. Its scope spans five areas of marketing work: content creation, campaign planning, brand voice management, competitive analysis and performance reporting.